The automatic cache breakpoint counts against the limit of 4 breakpoints per Claude Messages API request. It is created by a top-level `cache_control` field and sits on the last cacheable block, occupying one slot. That leaves at most 3 slots for additional explicit breakpoints, which are `cache_control` fields on individual content blocks. A request that already holds 4 explicit breakpoints has no slot free, and adding the top-level field makes the API return a 400 error.